`inference_geo` pins the inference geography of an agent in Claude Managed Agents (beta). It accepts two values, `"us"` and `"global"`, and it sits beside `id` in the object form of the agent's `model` field, the same place as `speed` and `effort`. If the field is left unset, the agent has no pin, and every model request uses whatever the workspace's default inference geo is at the moment the request is served.

```json
{"id": "claude-opus-5-6", "inference_geo": "us"}
```